**Q: A competitor shipped nearly the same feature and nothing happened to them. How much weight does the claude-for-legal feature risk assessment give that?**

Some, but it doesn't settle the matter. The precedent part of the `feature-risk-assessment` skill, in the `product-legal` plugin of Anthropic's claude-for-legal repository, asks whether another company has done something similar and what happened. If nothing bad happened, the skill calls that "useful, not dispositive". If something bad did happen, the assessment examines what was different about that company's situation and whether it applies to yours.

The skill also warns, "Don't overweight precedent." Its reasoning is that regulators change priorities, and one company getting away with something doesn't mean the next one will.